A solo lawyer's profile speaks of a "client update letter" where in-house counsel would have a "board memo". On the plaintiff side it describes a "case-value read", and on the defense side an "exposure read", each standing in for the in-house idea of "reserve methodology". These substitutions are defined by `cold-start-interview`, the skill that sets up the practice profile for the litigation-legal plugin in the anthropics/claude-for-legal repository.